Working out the bill for a cached, 250k-token prompt sent to Claude at higher output speed involves layers. The base is the premium per-token price, which is a multiple of the standard rate and holds over the entire context window, past 200k input tokens included. Prompt caching multipliers are then applied to that premium price, as is the data residency multiplier. This is how fast mode (`speed: "fast"`) is priced.